Dana runs legal operations at a manufacturer and meets each law firm's relationship partner every quarter. She usually spends the evening before combing invoices for odd entries and checking which matters have crept past their budgets, and she still walks in unsure she caught everything.

Claude Academy has a use case for exactly this job: outside counsel management, a legal workflow in Claude Cowork listed at 10 minutes. Its purpose is to surface off-pattern billing entries and budget drift before the partner call. Dana connects her matter system, points Claude at a folder holding her billing guidelines and budget tracker, and gives it one prompt. Claude flags entries that break from her guidelines, lists each matter drifting against its budget with the variance and the driver, and drafts talking points for the conversation.